**Q: What goes in the connect form for Jira & Confluence in Claude Tag, and where does my token get sent?**

With **Use an API token** selected, the form takes three values:

- the email address of the dedicated Atlassian account you created for Claude
- the API token from Atlassian, created without scopes
- your own site's hostname, such as `your-domain.atlassian.net`

Click **Connect** to save the connector. Claude sends the token only to the site whose hostname you entered.

Check the reach before you click. If this is the first credential for the service added from the **Claude's connectors** tab, it's on in every workspace and channel as soon as you save it.